During a weekend hackathon, a pair building a recipe-scaling helper stare at a long form in their own wrapper code, with fields for files, credentials, spending limits and labels. They want to know the least they must fill in to get going.

Creating a session in Claude Managed Agents requires two parameters. The first is `agent`, a string or an object that refers to an agent created beforehand. The second is `environment_id`, a string naming the environment, the template from which the tool container is provisioned. In the Python SDK the minimal call is:

```python
session = client.beta.sessions.create(
    agent=AGENT_ID,
    environment_id=ENVIRONMENT_ID,
)
```

Seven other parameters are optional: `title`, `resources`, `initial_events`, `vault_ids`, `budget`, `async_tools` and `metadata`. Optional does not always mean it can wait, though. Both `budget` and `async_tools` are create-only, so the pair should decide on them before making the call. A session created without `initial_events` sits in `idle` and starts no work.